Six latency changes and four Claude model, effort and thinking configurations are waiting to be tested together, and the measuring money covers only part of the work. The list of changes shrinks before any configuration is removed. Big measured effects stay, as does anything that shifted the second wait, the additional wait reported next to the chosen one. If the plan is still too large, configurations go next, though the leader at today's cost or less and the leader within the cost limit both remain. A measured latency search on a Claude API workload trims its combinations in this order.